Omar administers a Claude Team plan for a small architecture studio that has decided to drop it. One colleague has a script that summarizes site reports through the API, paid for with the credits the plan supplies each month, and she asks whether it will stop working the minute the plan is cancelled.

Those are the monthly API credits included with Claude Max, Ultra, and Team plans. When someone cancels such a plan or gets a refund for it, new monthly credits stop, while the credits already granted stay usable until they expire. Expiry comes at the end of each billing cycle. Omar can tell his colleague that the remaining credits will still cover her script until that date and that no new monthly batch will follow. He should also expect no money back for leftovers, because these credits weren't purchased and can't be refunded.